`path_pattern_count` is all that a Claude Tag proxy rule event says about a domain entry's path patterns. It appears on `ccr_agent_proxy_rule_created` and `ccr_agent_proxy_rule_updated` in the Activity Feed and holds the number of patterns. No rule event contains the text of a path pattern or a path prefix. For that text, read the domain entry or the Bundle credential, except that a read-only credential's paths appear only in claude.ai. The Claude Tag API is in beta for Claude Enterprise organizations only.